An engineer is building a settings screen for the email-agent demo in Anthropic's claude-agent-sdk-demos repository. The screen lists every inbox automation, but the package tracker vanished from the list the moment he switched it off in its file.

That follows from how the TypeScript class `ListenersManager` registers listeners, the scripts that react to email events. A file is registered only if its module exports both `config` and `handler` and `config.enabled` is true:

```typescript
if (module.config && module.handler) {
  if (module.config.enabled) {
    this.listeners.set(module.config.id, {
      config: module.config,
      handler: module.handler
    });
  } else {
    console.log(`Skipped disabled listener: ${module.config.id}`);
  }
}
```

A disabled listener produces the log message "Skipped disabled listener" and is never stored. It is therefore missing from `getAllListeners()`, and `getListener(id)` returns `undefined` for it. Setting `enabled: true` and reloading brings it back. A file that lacks either export is not registered either.